**Certificates**, on a Claude Enterprise MCP tunnel's page under **Organization settings > Tunnels** in claude.ai, is where an Owner revokes a certificate authority (CA). Revoking has an immediate effect: any install still using that CA fails its requests until an Owner adds the CA again or you replace it. During a replacement, ask for the revocation only once every install serves the new certificate and a tool-call test has passed. The CA to revoke is the one with the old fingerprint.